A sales engineer at a data platform company tends to send architecture details to everyone, including executives who only asked what the product would do for them. She wants a guide to how much detail each reader should get. Tribe AI's Brand Voice plugin for Claude Cowork treats this as technical depth, one of its tone dimensions, with three levels. High includes technical terminology, architecture details and specs, for technical audiences, implementation proposals and API docs. Medium explains industry terms when needed and describes features clearly, for mixed audiences, product demos and mid-funnel content. Low is outcome-focused, puts benefits over features and uses no jargon, for executive audiences, cold outreach and social media. By that model her note to the executives belongs at Low, and the specs belong in the implementation proposal.